**Q: What can Anthropic Sandbox Runtime actually control? Is it just files and domains?**

It goes beyond those two. Anthropic Sandbox Runtime (`srt`) lists four key capabilities. Network restrictions decide which hosts or domains can be accessed over HTTP/HTTPS and other protocols. Filesystem restrictions decide which files and directories can be read or written. Unix socket restrictions control access to local IPC (inter-process communication) sockets. The fourth is violation monitoring: on macOS, the tool taps into the system's sandbox violation log store to provide real-time alerts. That monitoring capability is described for macOS specifically.